**New to this: does Anthropic keep track of which tabs my browser has open, or do I?**

You do. With the Claude API's browser use tool (`browser_toolset_20260801`), the browser runs in your own environment, and your application is the source of truth for which tabs exist. Claude refers to a tab by its `tab_id`, and you report the tab state in a `browser_state` content block inside the tool result.

Claude never receives that block directly. The API takes its `tabs` list, along with any download entries in its `state_changes` field (the call's side effects), and renders them into text, which is what Claude reads. Your job is to send accurate structured data and leave the wording of that text to the API.